**Reference: where the claude-for-legal law-student plugin keeps its files**

The law-student plugin in Anthropic's claude-for-legal repository writes to two places. One is a fixed configuration path, and the other is the student's working directory.

**The practice profile.** This file is stored apart from everything else, and it survives plugin updates:

```
~/.claude/plugins/config/claude-for-legal/law-student/CLAUDE.md
```

**Working files.** All remaining files sit in the working directory, under a folder named `law-student/`. Bracketed parts of each path are placeholders for a subject, student, class, date, topic or assignment.

| Path inside `law-student/` | Contents |
|---|---|
| `flashcards/[subject]/cards.md` | One flashcard deck per subject |
| `irac-sessions/[student]/[date]-[topic].md` | Feedback from a single IRAC session |
| `irac-sessions/[student]/tracker.md` | Pattern tracking across sessions |
| `writing-feedback/[student]/[date]-[assignment].md` | Feedback from a single writing session |
| `writing-feedback/[student]/tracker.md` | Pattern tracking across sessions |
| `exam-forecasts/[class]/forecast-[YYYY-MM-DD].md` | Versioned exam forecasts |

The four folders are organized along different lines. Flashcards are grouped by subject, and each subject has a deck named `cards.md`. Exam forecasts are grouped by class, with the date in the filename distinguishing one version from another.

Both feedback folders are grouped by student and share a layout. An individual session gets its own dated file, named for the topic in `irac-sessions/` and for the assignment in `writing-feedback/`. Beside those files, each student folder holds a `tracker.md` that follows patterns from one session to the next.